**Block domain** is the button that saves a blocked host in a Claude Tag (Claude in Slack) bundle. To reach it, go to **Organization settings > Claude Tag** and open the bundle's page from the **Bundles** tab under **Claude's access**. Under **What's in it**, click **Add** and choose **Domain**. Select **Block**, fill in the fields (**Domain**, **Ports (optional)** and **Advanced**), and click **Block domain**. The new entry appears under **What's in it** with a **Blocked** badge.